Keeping sandbox files from leaving through the network starts with asking who controls each reachable host. In Claude Managed Agents (beta), a destination run by a stranger is one a prompt injection could use to carry files away. A domain where the public can post content fails that test, and a `*.` wildcard should be avoided as well. Name exact hosts that you run yourself or trust, such as your own `help.example.com`. The environment setting that holds them is `allowed_hosts`, spelled `allowedHosts` in Java and PHP and `AllowedHosts` in C# and Go.